**Q: We're on Canva Teams. My understanding is that our plan has no API access to brand templates, so a guessed template could come out off-brand. Is that right?**

That matches what the canva-creator skill in Anthropic's Small Business plugin says. According to the skill's gotchas file, which catalogues its common failure modes, Canva Pro and Teams users have no brand-template API access. If Claude guesses a template by its name and generates with the wrong one, the owner receives designs in the wrong colors and fonts and has to redo the work manually in Canva.

The file's example of the mistake has Claude announcing that it found "Square Post - Blue" and will use it for all feed posts, followed by 8 designs in blue for a brand that is green.